A genealogy service wants Claude to page through online parish archives, and its config file still names whichever model the team picked for an earlier project. Before wiring up the browsing agent, the developer needs to confirm that the `model` value will work.

The browser and computer toolsets in Anthropic's Python and TypeScript SDKs are in beta and support these models:

- Fable: `claude-fable-5-2`, `claude-fable-5-1`, `claude-fable-5`
- Mythos: `claude-mythos-5-2`, `claude-mythos-5-1`, `claude-mythos-5`
- Opus: `claude-opus-5-6`, `claude-opus-5-5`, `claude-opus-5`, `claude-opus-4-8`
- Sonnet: `claude-sonnet-5-6`, `claude-sonnet-5-5`, `claude-sonnet-5`
- Haiku: `claude-haiku-5-5`

That makes fourteen model IDs. If the configured value is missing from this list, the developer should switch to one that appears on it, for example `model="claude-opus-5-6"` in the Python tool runner call that also receives the browser driver.